**`enforced_spend_limit_reached` versus `linked_organization_spend_limit_reached`**

These similarly named Claude API errors in Claude Platform linked billing (beta) point at different parties.

| Error | Cause | Who acts |
| --- | --- | --- |
| 429 `enforced_spend_limit_reached` | Your usage tier's monthly spend cap | You |
| 402 `linked_organization_spend_limit_reached` | The customer's cap for your app, monthly spend limit or credit balance | A person with the Admin or Billing role at the customer |

The customer's spend cap for your app doesn't cause the 429, so the customer can't fix it.